**Following HTTP redirects without extra setup in Python**

When a server answers a request by pointing to another URL, an HTTP client either follows that redirect or hands the redirect response back. Anthropic's Python client was switched to follow redirects as its default on 2024-01-25. The change shipped in version 0.12.0 of the Anthropic Python SDK, also known as anthropic-sdk-python.